**Q: Submitting an MCP connector to the Claude directory. What's the "Test & launch" step in the portal for?**

The **Test & launch** step of the connector submission portal asks you to confirm that you have already tested your connector. The confirmation covers two things: that you exercised every tool through the MCP Inspector (https://modelcontextprotocol.io/docs/tools/inspector), and that you exercised every tool as a custom connector in Claude. It's best to finish both rounds before you open the portal so the confirmation is accurate when you reach that step. If you've only tried some of your tools, or only used the Inspector, complete the remaining testing first.